**The Confidence plugin's three-step migration workflow**

The Confidence plugin for Claude Code runs every feature flag migration in the same three steps: plan flags, plan code changes, then execute. This order holds whether the flags are coming to Spotify Confidence from PostHog, Eppo, Statsig or Optimizely. Two planning steps come before execution, and the stated purpose of the workflow is that the user can review every step before committing.